Message-building logic in a real-estate listing assistant is spread over a dozen files: one trims old turns, another toggles tools by subscription tier. Before adopting Claude Fable 5.1, the maintainer wants to find every spot that rewrites a conversation, without reading it all by hand.

Such rewrites matter because of preserved thinking: on Claude Fable 5.1, a thinking block sent back from an earlier turn fails the prefix check if anything before it changed, and the request can get a 400 error. Claude Code can do the audit. Run `claude update`, then run this prompt in the repository that builds the requests:

```text
/claude-api preserved-thinking-migration
```

With a different coding agent, give it Anthropic's guidance on changing tools or instructions without failing the prefix check, and ask it to fix every place where the code changes `system`, `tools`, or an earlier message between requests.